# Decision guide: choosing a literature connector for Claude

Claude for Life Sciences has three connectors that supply scientific literature: PubMed, bioRxiv / medRxiv and Scholar Gateway by Wiley. A connector links Claude directly to an outside platform or database. These three differ in what they return, so the choice depends on the kind of evidence a question needs.

**Choose PubMed for abstracts and full papers.** This connector reaches millions of biomedical research articles and clinical studies. Claude can use it to clarify an experimental approach, identify key findings, determine novelty and applicability, and surface specific papers for deeper exploration.

**Choose bioRxiv / medRxiv for work that journals have not yet published.** Through these two preprint servers, Claude searches, retrieves and analyzes manuscripts in the biological and health sciences. A preprint comes before formal journal publication and is not peer-reviewed, a status worth noting next to any finding taken from one.

**Choose Scholar Gateway by Wiley for relevant passages.** It provides authenticated access to the most relevant snippets of scientific research papers for use within Claude.

| Need | Connector | What Claude gets |
|---|---|---|
| Check whether a finding is novel | PubMed | Abstracts and full papers |
| See results ahead of journal publication | bioRxiv / medRxiv | Manuscripts without peer review |
| Pull the passages closest to a question | Scholar Gateway by Wiley | Snippets, under authenticated access |

A scientist who wants both biomedical research articles and manuscripts that precede publication needs two of the three: PubMed for the first and bioRxiv / medRxiv for the second.